The clinical-trial-protocol skill in Anthropic's anthropics/healthcare repository specifies what continues after a study is terminated early. Enrolled participants keep up safety follow-up, per protocol or on an abbreviated schedule. Adverse events are followed to resolution or stabilization, and participants are encouraged to complete a final safety visit. All data up to the termination point are collected and the database is locked. A final study report goes to FDA and the institutional review board (IRB), and results are posted on ClinicalTrials.gov per 42 CFR Part 11 if applicable.